Lin's video app ran on a clean test machine, but on her own workstation, where she had installed desktop development tools years earlier, it failed with a complaint about a missing version.

The error read "version `Qt_5.15' not found". For the Zoom Video SDK on Linux, the Zoom plugin's Qt5 dependencies guide, in Anthropic's knowledge-work-plugins repository, gives the cause as system Qt5 conflicting with the SDK's bundled Qt5. System Qt5 is the copy installed on the machine apart from the SDK. The fix has three parts: Lin removes system Qt5 from the path, ensures that the SDK's Qt5 libraries are found first, and sets RPATH (the library path on the build target) correctly in CMake:

```cmake
set_target_properties(${PROJECT_NAME} PROPERTIES
    BUILD_RPATH "${CMAKE_SOURCE_DIR}/lib/zoom_video_sdk"
    INSTALL_RPATH "${CMAKE_SOURCE_DIR}/lib/zoom_video_sdk"
)
```

The same guide warns that the Zoom SDK requires its bundled Qt5 libraries and that system Qt5 should not be installed.